Private equity, finance teams, venture capital and founders are the four groups that one plugin listing in the Claude marketplace names as its product's intended users. The product gives deal teams a data room, which the listing presents as a secure workspace for managing their most important documents. The product and its Claude plugin are both named Papermark.